An empty `thinking` field can make a content block look safe to discard, but in a Claude API tool use loop it has to be sent back. The rule covers the whole assistant turn: return each `thinking` block and each `redacted_thinking` block unchanged. Applications that select content blocks by type before resending need both type names in the selection. If the blocks don't match what the API returned, the request can get a 400 `invalid_request_error` saying that they cannot be modified.